**I keep tight control over my apt sources. How do I install the Claude Desktop .deb on Linux without it adding Anthropic's repo?**

Before installing, create the file `/etc/default/claude-desktop` containing this line:

```
CLAUDE_DESKTOP_ADD_REPO="false"
```

Then install the downloaded `.deb`. The order matters, since the file has to exist first. With that setting, the package for the Claude desktop app on Linux (beta) doesn't register Anthropic's apt repository.

The cost is in updates. Without the repository, apt won't deliver new versions of Claude Desktop, and the app doesn't update itself on Linux. To get a newer version, run the `.deb` download again and reinstall, or register Anthropic's apt repository later.